`Usage is paused for your organization` is a Claude Code runtime message, and the remedy for it is to contact Anthropic support. The way to do that is described at https://support.claude.com/en/articles/9015913-how-to-get-support. This differs from messages like `Usage credits ran out before the response was finished.`, where adding usage credits is the fix.